**A cleanup step that drops blank content can drop valid thinking blocks**

Some applications tidy a stored conversation by deleting any content block whose text is blank. With the Claude API, that filter also catches thinking blocks that have no text but are perfectly valid. Such a block belongs in the next request, returned just like the blocks around it. The mark of validity is the block's `signature`: as long as a signature is present, an empty `thinking` field is no reason to remove the block.